**Turning `incognitoChatsEnabled` off again**

`incognitoChatsEnabled` is the key that lets users of Claude Desktop on third-party platforms (3P), version 20.10192.0 or later, start incognito chats, which stay out of history and search. When an administrator who had set it to `true` turns it off again, users can no longer start new incognito chats. The ones already open continue, and the app still deletes them, for example when it quits or restarts or when the user signs out.